**Q: I'm writing a Claude apps gateway policy for people who work on both our platform and data teams. Is listing the two model ids enough, or do I need anything else in it?**

Listing both ids in `availableModels` covers the billing choice, but look at what else the two single-team policies configure. By default Claude apps gateway applies only the first policy that matches, and the pair policy for a group like `team-platform-and-data` is listed first, so members of that group get it in place of the `team-platform` and `team-data` policies. Copy into the pair policy any other settings that those two team policies set in `gateway.yaml`, so developers in the pair group keep them.